**Questions and answers for people who build integrations with Claude Code (2.1.202 to 2.1.207)**

Claude Code is Anthropic's agentic coding tool. It connects to MCP servers, loads plugins and emits OpenTelemetry (OTel) data.

*Can an MCP server learn about a session's additional working directories?* Yes, since 2.1.203. They are included in `roots/list`, and Claude Code sends `notifications/roots/list_changed` when the set changes.

*Why won't a server named "Claude Browser" register?* Version 2.1.205 reserved that name ahead of a Claude Desktop pane rename. "Claude Preview" is reserved as well, and user-configured servers can use neither.

*Why is `${user_config.*}` refused in a `headersHelper` command?* To fix a shell-injection problem, 2.1.207 began rejecting it in shell-form commands for plugin hooks, monitors and MCP `headersHelper`. For monitors and `headersHelper`, the script itself should read the value from a config file or the server's `env` block. Hooks can switch to exec form with an `args` array or use `$CLAUDE_PLUGIN_OPTION_<KEY>`.

*How can one workflow run be traced in telemetry?* From 2.1.202, telemetry emitted by workflow-spawned agents includes `workflow.run_id` and `workflow.name`. These attributes let a run's activity be reconstructed from OTel data.

*Does "Dynamic workflow size" limit the number of agents?* It does not set a hard limit. The `/config` setting, added in 2.1.202, guides how large Claude generally makes dynamic workflows, with small, medium and large agent counts, and it is advisory.

*Can Remote Control be switched on for every session in VS Code?* Version 2.1.203 added a Settings toggle for that, labeled "Enable Remote Control for all sessions".